### When an Owner hasn't turned on cloud sessions

Cloud sessions, meaning Claude Code sessions that run on cloud infrastructure, may not have been enabled by an Owner for your organization. If you try `claude --teleport` in that situation, the error text mentions Remote Control, because `--teleport` runs on the same session infrastructure as cloud sessions. The message that points to this cause is `Remote Control may not be available for this organization`.